A developer of a contract-drafting tool modeled key health as a strict toggle: a "broken" message opens a ticket and a "fixed" message closes it. The handler crashes when a "fixed" message shows up with no open ticket.

With organization webhooks (beta, Claude API), the events for customer-managed encryption keys don't always alternate. Either one can be missed, for instance when no request uses the key within about a day of the last refusal. A handler might therefore receive `external_key.failed` twice in a row, or `external_key.recovered` with no earlier `external_key.failed`.

The handler should accept both sequences. For either event it returns `2xx`, then calls `POST /v1/organizations/external_keys/{external_key_id}/validate` with `data.id` as the ID. It bases the ticket on the validation `status` and on a Messages API request in each workspace that uses the key.